**Artifacts** in the sidebar of Claude Desktop on third-party (3P) lists all of a user's designs and slide decks from the Design and Slides features. To export one, the user opens it and clicks **Export**. To copy one, the user opens it, clicks its name and clicks **Duplicate**. Deleting works from the list: the user right-clicks the design or deck and clicks **Delete**.